**Keeping a research agent on approved sites**

Mei runs a small market-research agent that should read only two trade websites. Her only safeguard so far is a sentence in the prompt, and she is about to move beyond a throwaway browser profile.

The browser toolset of the Anthropic Python SDK has a `url_policy` option for this. It is a `(context, url) -> None` function that checks the address of each `navigate` call, returning `None` to allow and raising `ToolError` to refuse. Left unset, `navigate` is not checked at all, so Mei should pass one before running her driver against anything but a throwaway profile.

```py
# MyBrowser: her BetaAbstractBrowserToolset20260801 subclass; my_policy: her check
browser = MyBrowser(backend, url_policy=my_policy)
```

The policy has a limit. It sees only the address the model asks for, never a redirect, a subresource or a navigation that a page starts. Those need request interception in the driver.